# How to let a coding agent drive mcpdo

`mcpdo` is the experimental MCP client in `@modelcontextprotocol/inspector` that connects to a server once and runs many commands against the named connection. The same package ships an agent skill that teaches a coding agent to operate it, so the connections the agent holds extend its toolset.

**1. Install the skill.**

```bash
npx skills add modelcontextprotocol/inspector --skill mcpdo
```

To locate the installable skill file inside the package, run `mcpdo agent-help --skill-path`.

**2. Add project instructions.** `mcpdo agent-help --instructions` prints a block meant for appending to a project's `CLAUDE.md` or `AGENTS.md`. Running `mcpdo agent-help` with no flag prints the guide itself.

```bash
mcpdo agent-help --instructions >> CLAUDE.md
```

**3. Expect non-interactive behavior.** With no TTY, or with `--format json`, `mcpdo` does not prompt when a server asks a question mid-call (an elicitation). The command comes back with `elicitationPending` and an `elicitationId`, while the call waits parked on the `mcpdod` daemon. `mcpdo elicitation/respond` answers it from any shell. The skill teaches the agent to answer these parked elicitations and to relay sign-in URLs to the person who will sign in.

**4. Decide how connections are named.** A command picks its connection with `@name` or `--connection`:

```bash
mcpdo @my-server tools/list --format json
```

To let commands omit the name even when stdin is not a TTY, set `MCP_ALLOW_DEFAULT_CONNECTION=1`. They then use the most recently used connection.